Plaintext advice from the Claude Messages API advisor tool (beta) depends on two conditions. First, the advisor model must be one that returns `advisor_result`: Claude Opus 4.8, Claude Opus 4.7, Claude Opus 4.6, Claude Sonnet 5 or Claude Sonnet 4.6. Second, the executor, meaning the model that handles the request and consults the advisor, must accept that model as a valid pair. The second condition can't always be met, since some executors accept only advisors that return encrypted advice.